A developer who wants written descriptions of product photos, with a long catalog supplied as accompanying text, needs a model that accepts both images and text and returns text. A 1M-token context window leaves room for large inputs. The developer should also know how recent the model's knowledge is: most extensive and reliable through June 2026, the same month as its training data cutoff. This profile belongs to Claude Opus 5.5, a legacy Opus model that is still available.